Buyers will uncover material issues during diligence, so a memorandum marketing a company for sale should not conceal them, even though it is a sales document that puts strengths first. Any pro forma adjustments or financial normalization in its numbers need clear labels and an explanation. Both points appear among the important notes of cim-builder, the skill for drafting Confidential Information Memorandums in the Investment Banking plugin of anthropics/financial-services.